**How the `claude gateway` binary gets its runtime image on AWS**

A runtime image for the `claude gateway` binary is among the things supplied by the reference deployment of Claude apps gateway on AWS. The gateway config, `gateway.yaml`, is baked into that image. The file responsible for both the image and the baked-in config is the `Dockerfile`, located in the anthropics/claude-code GitHub repository under `examples/gateway/aws`. Users should adapt it to their own environment, because the example is not a supported production deployment.